Lena manages an internal knowledge assistant and worries that an automatic grader will wave through answers that sound right but are half complete. The recorded end-to-end evaluation in the Claude Cookbook guide "Retrieval augmented generation" (July 2, 2024) shows what its judge rejected. There, Claude 3.5 Sonnet compared each Generated Answer with a reference Correct Answer and returned `<is_correct>false</is_correct>` in two kinds of case. The first was omission: one answer named the Claude Cookbooks but left out the Developer Console, so it gave only one of two required items. The second was substitution: another answer offered the API Quickstart and Workbench where the reference said claude.ai and the web Console. Lena can adopt the same judge-against-reference setup and read each `<explanation>` to see which key element went missing or was replaced.